**Three of us need to finish a Claude Slides deck tonight. Do we have to take turns, or pass copies around and merge them later?**

Neither is necessary. Teammates who have edit access to a Claude Slides deck can work in it at the same time as you. The slide thumbnails show who is on each slide, so you can see that one colleague is on slide 3 while another is on slide 8.

Edit access is the condition. The deck stays closed to other people until you share it, and Share lets you pick view, comment or edit for them, so give your two teammates edit. Each person you invite needs a Claude account.